**Is there a security tool where I can just ask questions like "which Claude accounts have too much access" without building queries?**

Sola Security supports plain-language questions about your Claude environment. It connects to the Claude Compliance API to bring Claude Enterprise activity, user access, and conversation data into Sola's AI-powered security platform. There, security teams can query that environment in plain language, correlate it with identity tools, and surface governance risks like overprivileged users and orphaned accounts.

In a Claude Enterprise organization, the Primary Owner must enable the Compliance API first. Once an access key exists, the Sola Security setup guide walks through the connection.